**Pull request description: small fixes from an eval audit**

The description below accompanies changes to an eval (graded test cases) that a team plans to hillclimb, meaning improve a Claude API prompt over repeated rounds against the score. File, function and case names are illustrative.

> **Changed**
>
> 1. `split.py`, `make_split()`: train held the lowest-scoring baseline cases. A split selected by score misleads, because those cases improve on a re-run by chance. Re-drawn at random, stratified by `tags[0]`.
> 2. `runner.py`: added a `status` field to each result and pinned the seed.
> 3. `grader.py`, `compare()`: values are now normalised before they are compared (see case 22).
> 4. `judge.py`: randomised A/B.
>
> **Not changed, for your decision**
>
> At 100 cases × 2 reps the noise floor on the pass rate is about ±7 points, and the gain you hope to detect is 3 points. A noise floor above the effect sought can make the numbers actively misleading. You might consider more reps, the cheapest lever. If a budget or deadline set the current size, you are better placed to weigh that.

Three habits show in this text. Findings that needed only a small change were fixed. The listed changes point at evidence of the kind that makes a finding usable (a file, a function, a case ID or a transcript line), where a remark like "some labels may be stale" would offer nothing to act on. The open item states an observation, its possible impact and one concrete change, then leaves the choice with the eval's author, who may know of a constraint or a deliberate trade-off.